`ant beta:sessions connect` gives the Anthropic CLI (`ant`) an interactive viewer for a Claude Platform session. The viewer is operated with keybindings and shows a prompt for allowing or denying tool calls. The command carries the `beta:` prefix. Passing `--web` starts a local viewer instead, and that viewer has rules of its own for its URL and its lifetime.

```
ant beta:sessions connect
ant beta:sessions connect --web
```